**Where an `sevt_` ID goes in a tool reply**

Holding an event ID like `sevt_abc123` from a Claude Managed Agents session (beta header `managed-agents-2026-04-01`), a client chooses the JSON key according to what it is sending. For a permission decision, even one about a custom tool's paused call, the key has no `custom_` prefix:

```json
{"type": "user.tool_confirmation", "tool_use_id": "sevt_abc123", "result": "allow"}
```

For the output of a custom tool the client has run, the prefix is present. A `user.tool_confirmation` therefore references the call through `tool_use_id`, and a `user.custom_tool_result` references it through `custom_tool_use_id`.